A contractor building a lobby kiosk for a hotel finds that his Windows C++ app calls into a Zoom video session, yet some of the event notifications he expected never reach his code. His code starts joining first and attaches its event handler on the next line.

That order is the problem, according to the Zoom plugin's session join example for the Zoom Video SDK on Windows (anthropics/knowledge-work-plugins). The handler, called the delegate, must be registered before the join call. Registering it afterward is too late, and callbacks will be missed. Here `g_sdk` is the SDK object, `MyDelegate` is his handler class, and `context` holds the session settings.

```cpp
// CORRECT
g_sdk->addListener(new MyDelegate());
g_sdk->joinSession(context);

// WRONG - callbacks will be missed
g_sdk->joinSession(context);
g_sdk->addListener(new MyDelegate());  // Too late!
```